A skill URI in SEP-2640, the Final MCP Skills Extension proposal created 2026-04-23, is scoped to the server that serves it. Two connected servers can both serve `skill://refunds/SKILL.md`, and those are unrelated skills. Hosts therefore MUST preserve the server identity and the `uri` together wherever a skill is recorded or addressed. That covers the registry, persisted approvals, the cache, and any tool or path through which the model reaches the skill. None of these may be keyed on the `uri` alone.